# Choosing `-c` options for the riv2025-long-horizon-coding-agent-demo stack

The AWS CDK stack in anthropics/riv2025-long-horizon-coding-agent-demo deploys the demo's Claude Code Agent on ECS Fargate. The repository is archived and meant as reference code. Its infrastructure README lists six settings, each passed to `cdk deploy` with the `-c` flag. The questions below match a need to an option.

**Should resource names carry a different prefix?** Set `projectName`. Its default is `claude-code`.

**Are separate development, staging and production deployments needed?** Set `environment` to `dev`, `staging` or `prod`; `dev` is the default. Every environment becomes a separate stack with its own ECS cluster, EFS filesystem and log groups, and its resources are isolated.

```bash
cdk deploy -c environment=dev
cdk deploy -c environment=staging -c cpu=2048 -c memory=8192
cdk deploy -c environment=prod -c cpu=4096 -c memory=16384
```

**Does the container need more or less capacity?** Adjust `cpu` and `memory`. CPU is counted in units, 1024 to a vCPU, and defaults to `2048`. Memory is in MB and defaults to `8192`. The README's production example doubles both, to `4096` and `16384`.

**Is lower cost the priority?** Set `useFargateSpot=true`, which switches to Spot instances that the README describes as 60% cheaper. The option is `false` unless changed. The README's cost-optimized example pairs it with a smaller container and shorter log retention:

```bash
cdk deploy -c useFargateSpot=true -c cpu=1024 -c memory=4096 -c logRetentionDays=3
```

**How long should logs be kept?** `logRetentionDays` controls CloudWatch log retention and defaults to `7`.